# Code review: a Claude Code project settings file

A pull request adds this `.claude/settings.json`, the project-level settings file for Claude Code:

```json
{
  "plansDirectory": "docs\\plans",
  "taskOutputMaxChars": 50000,
  "skillListingMaxDescChars": 2048,
  "askUserQuestionTimeout": "10m"
}
```

**`plansDirectory`: change the separator.** The key names the folder for plan files written in plan mode, resolved against the project root, and a project file is a valid place for it. On macOS, Linux, and WSL, though, a resolved path containing a backslash makes Claude Code store plans in `~/.claude/plans`, the location it uses when the key is unset. A path leaving the project root, such as `"../plans"`, gets the same fallback. Use `"docs/plans"`, which Windows accepts as well.

**`taskOutputMaxChars`: delete it.** It was removed in v2.1.277 along with the `TaskOutput` tool, and current versions are unaffected by it. Claude now opens a background task's output file with `Read`.

**`skillListingMaxDescChars`: acceptable.** This caps each skill's `description` and `when_to_use` text in the skill listing that Claude sees every turn. Moving from the default `1536` to `2048` preserves longer descriptions and costs more context per turn.

**`askUserQuestionTimeout`: wrong file.** The value is valid; the options are `"60s"`, `"5m"`, `"10m"`, and the default `"never"`. It lets an unanswered `AskUserQuestion` dialog continue after idle time with the options already selected. Its scope is user or managed, so it doesn't belong in project settings. Developers can set it through **Question auto-continue timeout** in `/config`, which saves to user settings and is hidden while managed settings or `--settings` set the key.

Revised file:

```json
{
  "plansDirectory": "docs/plans",
  "skillListingMaxDescChars": 2048
}
```